**Q: How does the prior-auth-review-skill in anthropics/healthcare handle the obvious failures, like a skipped step, a file it can't save, or a connector that isn't set up?**

Anthropic's skill gives an instruction for each. If Subskill 2 (Decision & Notification) is invoked without `waypoints/assessment.json`, Claude tells the user to complete Subskill 1 (Intake & Assessment) first. If Claude cannot write a waypoint file, one of the JSON files holding each stage's output, it displays an error with the file path, checks permissions and disk space, and offers a retry. If required MCP connectors are unavailable, the error lists the missing ones; the skill needs the CMS Coverage, ICD-10 and NPI connectors. For all errors, it calls for clear, actionable messages and options for resolution.